A stale copy of a model or metric is a risk for anyone drafting a report or board deck. One way to avoid it, by the vendor's own account, is to have an AI assistant bring the most recent approved version straight into the draft. This is a use case that Rockhopper gives for Rockhopper MCP on its Claude marketplace page, and it applies to files enrolled in a Rockhopper workspace.